An orchestra's developer wants Claude to reach the donor database, which trades a signed token for access, and asks for a two-hour token.

The fit is an `oauth2_jwt_bearer` credential in a Claude Tag Bundle, added through the Claude Tag API (beta, Claude Enterprise organizations only). Claude Tag signs a JSON Web Token (JWT) and exchanges it for an access token. Two hours is too long for the JWT, because `jwt_lifetime_seconds` allows 1–3,600. `private_key` can be 65,536 bytes, and `token_endpoint`, `issuer`, `audience`, `subject` and `scope` can be 4,096 bytes each. Anything outside these limits returns `400` with no error code.

This Python request uses the one-hour maximum:

```python
from pathlib import Path
import anthropic

client = anthropic.Anthropic()

credential = client.beta.organization.claude_tag.bundles.credentials.create(
    "capp_011CZkZjLP1cWxj5EtMmdgbq",
    display_name="Donor database",
    allowed_hosts=["donors.example.com"],
    auth={
        "type": "oauth2_jwt_bearer",
        "private_key": Path("private-key.pem").read_text(),
        "token_endpoint": "https://login.example.com/oauth2/token",
        "issuer": "donor-client",
        "audience": "https://login.example.com",
        "jwt_lifetime_seconds": 3600,
    },
)
```